**Q: Which manifest settings force a custom Entra app for the Claude Office add-in?**

A: According to the claude-for-msft-365-install plugin, four manifest keys require an Entra (Azure AD) app registered in your own tenant, and setting any one of them is enough.

- `graph_client_id`, used for Outlook, requires it because Microsoft Graph permissions are consented against your app rather than Anthropic's.
- `entra_scope` requires it because the access token must be audienced to your API resource.
- `gateway_auth_source=entra` requires it because your gateway, or a Foundry resource, validates a token audienced to that resource.
- `graph_cloud` with any value other than `global` requires it because Anthropic's app exists only in the commercial cloud.